Four rows and three columns let a teacher compare the tiers of an English language arts lesson side by side. Groups A, B and C (Below, At and Above grade level) run across the top. Down the side are the standard each tier is grounded in (a prerequisite for Below, a forward standard for Above, a dash for At), scaffolds or extension in fragments capped at 25 words per cell, a single specific conferring prompt for each tier, and the worksheet tasks. The `k12-lesson-differentiation` skill calls this Tier Design and requires a single `table` block instead of three stacks of labeled paragraphs.